The Enterprise Admin Console can manage the Claude for M365 add-in, and members of a deployment managed this way sign in with a Claude account. For these members, three kinds of data carry the identifiers that apply to a Claude account sign-in: feature-flag requests, usage events, and the session records that Sentry keeps. Those Sentry records count sessions and crashes.